**Can Claude Code pull product data off a website into a spreadsheet file?**

Yes, when the session is connected to your browser through the Claude in Chrome extension (version 1.0.36 or later). Launch Claude Code with `claude --chrome`, then name the fields you want and the output format:

```text
Go to the product listings page and extract the name, price, and
availability for each item. Save the results as a CSV file.
```

Claude goes to the page, reads what's on it, and compiles the values into a structured format, which in this example is a CSV of names, prices, and availability. The work happens in a visible browser window. If Claude hits a login page or a CAPTCHA along the way, it pauses and asks you to deal with it manually.